**Scope of the Settings > Account "Delete Account" procedure**

The "Delete Account" procedure, reached through Settings and then Account, applies to Anthropic's consumer products. Those include Claude Free, Claude Pro and Claude Max, along with Claude Code when it is used by accounts on those plans. Commercial products, such as Claude for Work and the Anthropic API, fall outside this procedure, and Anthropic provides separate guidance for them.